The login module in a school-bus tracking backend defaults to sending its secret in an HTTP Basic header, and it offers a grant that trades a username and password for tokens. The developer adding Claude account login wants to know which defaults survive.

Neither appears among the values advertised for signing in with Claude, which is in beta. The token endpoint is `https://auth.claude.com/v1/oauth/token`, and the discovery document describes what it accepts.

`grant_types_supported` lists `authorization_code` and `refresh_token`. A refresh token is returned only when the sign-in included the `offline_access` scope.

`token_endpoint_auth_methods_supported`, the ways a client authenticates itself, lists `private_key_jwt`, `client_secret_post`, and `none`.

The developer should set the module to `authorization_code` for the login and choose a client authentication method from those three.